A site reliability engineer is told that an agent for catalog updates will soon need somewhere to run. She wants a list of what to design now and is tempted to leave monitoring until launch.

In Anthropic's forward deployed engineering (FDE) playbook, "How Anthropic's engineers turn ideas into AI agents" (December 7, 2026), the place an agent runs is the agent runtime: the sandboxed environment where the agent runs and its tools execute. Its design must account for isolation, credential handling, and network access. "Securely deploying AI agents" goes deeper on sandboxing options.

Alongside the runtime, the supporting infrastructure must cover container lifecycle management, session state storage, and observability. The FDE team says that investing time in setting up these components early will reduce the time spent on production setup later.